**Q: In Anthropic's Enterprise Search plugin, I assume I have to hand Claude a list of my connected tools before it can search them. Correct?**

No. The plugin's source-management skill, found in the anthropics/knowledge-work-plugins repository, tells Claude to determine which MCP sources are connected by checking the tools that are available. Each source, such as chat, email or cloud storage, corresponds to a set of MCP tools. The skill's test is a single sentence: "If a tool prefix is available, the source is connected and searchable." So when the tool prefix for an email source is among the available tools, the skill has Claude treat email as connected and searchable.